**The `status` attribute of `builtin_m365_call`**

In Claude Desktop on 3P, the `builtin_m365_call` audit event for the local Microsoft 365 connector reports each approved call's outcome in its `status` attribute. There are five values:

- `ok`
- `error`
- `cancelled`
- `user_disconnected`: no tool ran, because the user isn't signed in to the connector
- `respawn_failed`: no tool ran, because the app couldn't start or reach the connector

The last two appear only when no tool ran.